300 seconds is the longest pause that one waiting action can specify in the Claude Messages API computer toolset. The length of the pause is a number in the `duration` field, counted in seconds. That field belongs to `ComputerWaitInput`, the input for the action whose tool-use block carries the name `wait`. The input below uses the maximum value:

```json
{
  "duration": 300
}
```